**On-demand compaction and non-summarizable content**

On-demand compaction (Claude Messages API, beta `compact-2026-09-04`, select models) swaps earlier messages for a `compaction` block holding a text summary. The summary can't carry these items when they sit inside the summarized messages:

- images
- documents
- `container_upload` blocks
- fetched URLs

All four are gone once the block replaces the messages that held them. Anything from this list that a later turn still depends on must be restated or uploaded again by the application.